Approval is required for each call to an MCP server's tools when you connect that server to a Claude Managed Agents (beta) agent and specify no permission policy. The pause comes from the API default for MCP toolsets, which is `always_ask`. Setting another policy on the `mcp_toolset` entry replaces it. On Amazon Bedrock, expect something different from the same request. A policy-free MCP toolset there gets `auto`, the policy under which the server allows a call, denies it, or asks you. Where `auto` isn't available on Bedrock, the toolset gets `always_ask`.